"Where does this setting go?" asks a developer wiring Claude into a camping-gear shop's product comparison page. She wants to state how many tokens Claude should spend and can't tell which argument carries it.

The setting is effort, and in the Messages API it is the `effort` key inside `output_config`. With the Python SDK:

```python
client = anthropic.Anthropic()

response = client.messages.create(
    model="claude-opus-5-6",
    max_tokens=4096,
    messages=[
        {"role": "user", "content": "Compare down and synthetic sleeping bags"}
    ],
    output_config={"effort": "medium"},
)

for block in response.content:
    if block.type == "text":
        print(block.text)
```

If she omits the value, the model's default level applies. Passing that default explicitly gives exactly the same behavior as omitting it. Because `medium` is the default for Claude Opus 5.6, this request would behave identically without the `output_config` line.